**No need to disconnect a customer to upgrade their approval**

An engineer at a podcast show-notes service drafts a migration script: disconnect each older customer, create a new profile, and sign them up from scratch. The aim is to get those customers their own tokens.

The service uses Linked billing, the beta Claude Platform feature through which customers pay for Claude usage from their own Claude organization. Its older customers approved only the deprecated scope `org:billing_attribution`. Moving them to their own tokens requires each customer to approve again, this time with the scopes `billing:attribution offline_access`.

Approving again means sending the customer through the same approval as when they first linked. The service uses the customer's existing user profile and doesn't unlink them first, so both the disconnect step and the new profile come out of the script.

Beforehand, the app needs a default workspace, plus `billing:attribution` and **Offline access** turned on under its **Permissions** tab in the Claude Console.